`$client->files->download()` is the PHP SDK method for retrieving a file that Claude's code execution tool created in the Files API. The same operation has a REST form and a CLI form:

| Interface | Form |
| --- | --- |
| REST | `GET /v1/files/{file_id}/content` |
| CLI | `ant files download` |
| PHP | `$client->files->download()` |

In the REST path, `{file_id}` stands for the file's identifier. Files that code execution creates in the Files API persist until they are deleted.